On a team writing an MCP (Model Context Protocol) client, Amara was asked to draft ideas for showing a model's reply to a server gradually instead of all at once. She wanted to know whether the protocol's authors had sketched a direction.

SEP-1577, Sampling With Tools, created 2025-09-30, offered one as a possible follow-up. Sampling, where a server requests a completion through `sampling/createMessage`, could be streamed using notifications that carry a payload, perhaps with a new method called `sampling/createMessageStreamed`. The SEP noted that results would then need delta types, meaning types for partial pieces of a result, much like the streaming APIs of the Claude API and the OpenAI API. None of this was part of SEP-1577 itself, so Amara can treat the method name as a design suggestion from that proposal and not as something the SEP defined.